To save time, Kwame planned to permit one broad folder, `/home`, for everyone on his bioinformatics cluster. A colleague suggested permitting each person's home directory instead and marking it read-only.

Neither plan is safe for Claude Desktop SSH remote sessions, in which Claude Code runs on the remote host. The `allowedWorkspaceFolders` setting shouldn't list the SSH user's home or a folder that contains it, such as `/home`. The home holds SSH keys and shell startup files, and Claude can read those when they sit in a listed folder. The colleague's idea falls short too: setting `mode` to `ro` on `~`, which means the SSH user's home on the host, doesn't keep Claude from changing those files. Kwame should list only the folders that researchers work in, such as `~/projects`.